# Questions and answers: small edits that break the Long-Horizon Coding Agent Demo

The answers below come from the onboarding guide of `anthropics/riv2025-long-horizon-coding-agent-demo`, an archived repository in which a coding agent runs on AWS Bedrock AgentCore. Each concerns one file where a minor change or omission causes trouble.

**I added an environment variable to the `launch` target in the Makefile. Is that enough?**
No. It also has to go into `update-runtime-env`, which calls `update-agent-runtime` with the full list of variables. A variable missing from that list silently disappears on the next update. The team traced issues #5 through #13 to this: `CLAUDE_CODE_USE_BEDROCK=1`, the setting that selects the Bedrock endpoint, was being wiped repeatedly. The two targets must stay in sync.

**Can I leave `VPC_ID` out of `Makefile.local`?**
Only if you pass `-c vpcId=<YOUR_VPC_ID>` to CDK yourself. A CDK deploy without `vpcId` creates a new VPC, the AWS account has a VPC limit, and the guide describes an accidental extra VPC as annoying to clean up. With `VPC_ID` set, `make deploy-infra` passes the value automatically.

**Would it be simpler to run the container as root?**
It would break `bypassPermissions`. The Claude Code CLI refuses `--dangerously-skip-permissions` when it runs as root, so the Dockerfile creates a non-root user named `agent` with UID 1000. The `USER agent` line should not be changed.

**What should I watch for when editing JSON in `bedrock_entrypoint.py`?**
Some JSON strings there are constructed inside Python f-strings, where curly braces must be double-escaped as `{{` and `}}`. This has already caused bugs in the project.